Function definitions written for OpenAI mostly transfer to Claude as they are. Whether they sit under `tools[n].function` or under `functions[n]`, which OpenAI deprecated while recommending `tools`, Anthropic's OpenAI SDK compatibility layer fully honors `name`, `description`, and `parameters`. What does not transfer is enforcement: tool use JSON is not guaranteed to follow the supplied schema, and getting that validation means moving to the native Claude API with structured outputs. The field that the layer passes over is `strict`.